To forecast a desktop automation request before sending it, use the Claude API's token counting endpoint, then compare the estimate with the exact figure in the response `usage`. Expect image input charges for every screenshot or zoom image placed in a tool result, more tokens for the execution results Claude receives, and separate costs for any bash or text editor tool in the same request. All of this falls under standard tool use pricing, which the computer use tool follows.